**Q: We've built integrations for years and I'm evaluating the Versori Skills plugin. My understanding is that Claude can take a project all the way to production with it, not just write code. Is that right?**

Yes, according to Versori's listing in the Claude marketplace. Versori names five things that Claude can do with the Versori Skills plugin, which is built for data integrations on the Versori platform and the versori-run SDK. Claude can bootstrap projects, configure systems and connections, and generate type-safe TypeScript workflows. It can also run local validation via Deno and deploy to production. Code generation is therefore one item among five, alongside project setup, configuration, local validation and deployment. These capabilities are Versori's own description of its plugin.